For the strongest check on which Claude Tag agent is calling, the sample gateway in anthropics/claude-tag-wif-gateway-sample matches each token's subject exactly against a list of known agents, and this is its default approach. Every listed subject must start with your organization's Subject prefix, shown in the **Connect a gateway** dialog. The pins carry a maintenance cost: recreating a channel means updating that channel's entry. These exact-match entries live in `config.yaml` under `principals`.